On the Claude marketplace, the Verified developer tier marks plugins whose developer's identity has been verified by Anthropic. One plugin with that tier, filed under both the Data and the Websites categories, is the set of Google Analytics 4 skills published as GA4 Skills by Automations.app.